# Briefing: how `/math-proof:siege` copes with running unattended

`/math-proof:siege`, a skill in the math-proof plugin from anthropics/claude-plugins-official, has a Claude Code session orchestrate hours of judge and worker sub-agents on one mathematics problem. Four of its rules deal with interruptions.

**No one to ask.** The skill informs Claude that no user will reply during the session. It forbids ending a turn to ask what to do, waiting for confirmation, or stopping early just because a problem occurred. Errors, interrupted results and empty replies from sub-agents are written into `index.md` or `state.md`, a single lost worker counts as normal, and work continues until the protocol completes or a stated rule says to stop.

**Completion is checked by script.** After each batch of workers, called a wave, the bookkeeping script's `answers` command reports every query as "answered", "partial" or "no answer". A query is answered when its `{Q}.answer.md` file ends with that query's end line. A "TOTAL (n queries): …" line sums the three counts, and the session does not read the answers to reach these verdicts.

**Memory lives in a file.** Claude rewrites `state.md` in the run directory after each step, recording the protocol, settings, phase, attempt counters and a one-line-per-step log with each round's wave cap and each wave's worker type and final TOTAL line. If the conversation is compacted, this file is Claude's only memory, and the skill directs it to reread `state.md` and `SKILL.md` whenever it is unsure of its place.

**A halt can be resumed.** When too few of a round's queries come back answered or partial to meet the script's FLOOR number, Claude stops and tells the user that a usage limit or outage most likely cut the workers off, that the files are intact, and that repeating the same `/math-proof:siege` line in that directory resumes the run after the cause clears.